Advancing the pagination cursor after a failed request would move past data you never received. So when a Compliance API local session endpoint (for sessions on users' machines) answers 503 because the index or the captured content is temporarily unavailable, resend the same `page` value and back off exponentially. An index outage comes from load or a backend condition and passes. A captured content outage usually passes too, but not always, for instance when an organization's customer-managed key cannot be used. You can spot this pair of `overloaded_error` bodies by their shared ending, `Try again shortly.`